**Q: I've done plenty of OIDC integrations. Users keep reaching the Linked billing approval page signed in with personal Claude accounts, so I added `login_hint` and `prompt=select_account`. Why is nothing changing?**

Those two OpenID Connect parameters don't affect which account the approval page uses. In Linked billing, a beta feature of Claude Platform OAuth, your app has no way to choose the account. The page takes the Claude account signed in to the browser.

The fix is on the user's side. The approval page displays the signed-in account and lets the person switch, for example from a personal account to a work one, so tell users to check it before approving. The page can also ask someone who is already signed in to sign in again.